`fastModePerSessionOptIn`, the Claude Code key that makes people run `/fast` in each session where they want fast mode, can be deployed organization-wide through server-managed settings by Owners on Team or Enterprise plans. Setting it in managed settings has a further effect: `/fast on` is refused outside interactive terminal sessions, with a report that your organization has disabled fast mode. The refusal covers non-interactive mode, the VS Code extension and cloud sessions.